**`break` on failure leaves browser calls unanswered**

*In my own loop I `break` out of the call list as soon as one browser action errors, then send whatever results I have. That satisfies the stop rule, right?*

Only half of it. The browser use tool does require stopping at the first failed call in a turn, so not running the later calls is correct. Each of those calls still needs a `tool_result`, though, and `break` drops them.

With the beta browser toolset in the Python or TypeScript SDK, running without the tool runner, keep iterating and set a flag. Suppose Claude asks for `navigate`, `left_click` and `screenshot`, and `navigate` fails. You send three results: the real error, then two answers marked `is_error`, each with the call's `toolset_name` and the text `Not executed: an earlier action in this turn failed.`